**Value formats for `scope` and `client_id` (Claude Managed Agents vault credentials, Ruby)**

`scope` and `client_id` are keys of the `refresh` hash in an `mcp_oauth` credential, the OAuth credential that a Claude Managed Agents vault (beta) stores for an MCP server. In this Ruby Slack example both are strings. `scope` names two scopes in a single string with a space between them. `client_id` is made of digits and a dot, and it is written in quotes.

```ruby
refresh = {
  token_endpoint: "https://slack.com/api/oauth.v2.access",
  client_id: "1234567890.0987654321",
  scope: "channels:read chat:write",
  refresh_token: "xoxe-1-...",
  token_endpoint_auth: {type: "client_secret_post", client_secret: "abc123..."}
}
```